**Graceful stop vs. forced stop: what's the actual difference?**

*Self-hosted Claude Managed Agents. Short version, please.*

The two modes of the beta endpoint `POST /v1/environments/{environment_id}/work/{work_id}/stop` differ in when the work item reads `stopped`.

By default, the item first moves to `stopping`. The worker sees the request on its next lease heartbeat, cancels the session's in-flight tool calls and confirms the shutdown, and only then does the item become `stopped`.

With `force: true`, the item is marked `stopped` immediately, with no wait for the worker's confirmation.

The timing of tool calls is the same in both modes. A forced stop doesn't end an in-flight tool call any sooner, because the worker still learns of the stop on its next heartbeat.